An effort sweep on the Claude API compares the same tasks at several effort settings, and it can run in a cost-only form when no outcome check exists. The matrix is unchanged except that the pass-rate column is dropped. For every task, the report lays the outputs from each setting side by side so that a person can judge quality directly. The report should state plainly that this mode ran, and no grader should be invented to fill the missing column.